**Worked example: two sessions with memory on one host**

Suppose a developer self-hosts Claude Managed Agents sessions and wants two of them, A and B, running on the same machine, each with a memory store attached.

**The naive layout fails.** Managed Agents memory stores mount at a fixed path on the sandbox filesystem. If A and B both ran on one unvirtualized machine, they would use that same path, and each would read and overwrite the other's memories. For this reason, the self-hosted sandboxes README in Anthropic's claude-quickstarts repository recommends one container per session as the way to run more than one session per host once memory is attached.

**The `docker-memory/` demo follows that layout.** Its host side is the `ant` CLI poller also used by the baseline `docker/` demo, which claims sessions from the self-hosted environment's work queue. The steps for the two sessions are these:

1. The poller claims session A, which gets its own Docker container. Session B gets a separate one.
2. Inside each container, the Python SDK's `EnvironmentWorker` downloads that session's memory store to `/mnt/memory/...`.
3. The worker syncs edits to the memories back, and then exits.

**Credentials are separated too.** The environment key, which the host uses to poll the queue, never enters either container. A's container authenticates with a per-session token, and B's does the same with its own. As a result, A cannot reach B's work or memories, and B cannot reach A's. The README inside `docker-memory/` covers the mechanics in detail.